A podcast network's developer splits Claude costs by show, with one claude.ai project per show. To check her numbers, she adds up the rows and compares them with a figure that a colleague jotted down, and they differ by a visible amount.

That figure is the wrong yardstick. For a Usage and Cost Analytics API report by project or project tag (beta, header `analytics-usage-cost-2026-08-24`), the total is the result of the same request sent again with its group-by values left out.

Once she has that total, the size of the gap tells her what to do. A difference only in the last few decimal places is rounding. For anything larger, the first check is whether her sum included the rows that have no project or no tag value. Those rows are expected, and a sum that skips them falls short.